# Design note: sampling and per-user reports for Managed Agents traces

**Goal.** A team wants to sample the OpenTelemetry traces of its Managed Agents sessions on the Claude API and to group agent work by user. The unit of work is the `anthropic.session.turn` span, which covers one trigger on one session thread.

**Sampling happens per request.** A turn's spans follow the sampled flag of the request that led to the turn. A `traceparent` header with the flag off looks like this:

```
traceparent: 00-4bf92f3577b34da6a3ce929d0e0e4736-00f067aa0ba902b7-00
```

The plan has to allow for two exceptions:

* A turn that starts at the end of a workflow run is still emitted when the session's requests had the flag off. It has no parent and opens a new trace, so the destination can receive turns from sessions whose requests weren't sampled.
* When a new message ends a turn that the API didn't emit, the API also skips the next turn. A mid-turn message therefore can't be relied on to bring tracing back.

**Messages reshape turns.** A new message that the agent reads during a turn ends it and starts another. On a thread that uses async tools, the message is added to the current turn instead.

**User grouping needs a fallback.** The `user.id` attribute is on a turn's span only if every message in the turn has the same user ID. After a message with a different ID, spans under the turn don't carry `user.id` either. The report should include a bucket for turns and child spans without the attribute, so that turns with messages from several users are still counted.